**Google Cloud (Anthropic managed): version header and model field**

Google Cloud (Anthropic managed) follows the direct Claude API example in how a request to the beta Create a Message endpoint (Messages API) gives its version and model. The version is an `anthropic-version` header, and the model is the `model` field of the JSON body:

```bash
-H 'anthropic-version: 2026-10-21' \
-d '{
      "max_tokens": 1024,
      "messages": [{"content": "Hello, world", "role": "user"}],
      "model": "claude-opus-5-5"
    }'
```